Every test question Ruben wrote for his outdoor-gear shop's support bot is easy, along the lines of "How long do I have to return something?" The bot passes them all, and he can't tell whether it reads the policies or just spots keywords.

The Claude Cookbook's Python notebook "Generate synthetic test data for your prompt template" shows a harder standard. In its Acme customer support example, the plan that `claude-sonnet-5-5` wrote says a good test question needs information from more than one policy section and has a wrinkle, such as an item bought on sale or a return outside the window. That checks for careful reading instead of keyword matching.

One generated question concerned Rocket Skates bought about 3 weeks earlier, tried once and probably on clearance, and also asked who pays for return shipping. Ruben can run his own template through the notebook and check its plan for similar wrinkles.